**`served_version_id` as the final setup action**

`served_version_id` pins a plugin when you set it through the Claude Enterprise Plugins API:

```
POST /v1/organizations/plugins/{plugin_id}

{"served_version_id": "<the version's ID>"}
```

Members then stay on that version, and later uploads are stored without being served. Send the request even when the version is already the served one. On a plugin that was pinned earlier by any means, it sets the pin through the API. Unpinning does not exist, so each future build reaches members only if it is promoted.